Priya runs finance operations at a logistics company. An engineer has asked for a higher spending cap, and she has the ID of that one ask pasted in a chat message. She wants to look at that single item and nothing else.

The Claude API covers this with Get Spend Limit Increase Request, a beta organization endpoint that retrieves one spend limit increase request. It is a GET call, and the request's ID goes at the end of the path:

```
GET /v1/organizations/spend_limit_increase_requests/{spend_limit_increase_request_id}
```

Priya replaces the placeholder in braces with the ID from the chat and sends the call to `https://api.anthropic.com`. The answer describes that one request; in the example 200 response, the object carries fields such as `status`, `period` and `created_at`.